Configuration, rather than code, is often what resolves a Zoom Video SDK request to assign a license or enable a feature. The typical steps are to verify the account and admin settings in the Zoom portal or Marketplace and to make sure the SDK credentials belong to the right account. This advice appears in "Video SDK Licensing and Account Prereqs", a reference in the video-sdk skill of the Zoom Plugin for Claude, kept in Anthropic's knowledge-work-plugins GitHub repository.